To be extra safe against expired tokens, the developer of a ski resort's lift-operations agent told the server to refresh its model-proxy token ten minutes early. The tokens last only five minutes, and now the server refuses every one it receives.

The setting in question is `inference.credentials.renew_before` (`CMA_INFERENCE__CREDENTIALS__RENEW_BEFORE`) on a self-hosted Claude Managed Agents server. It applies with `inference.provider: gateway` and the `oauth_exchange` supplier, which provides short-lived tokens. The server stops using a cached token this long before it expires and gets another for the next model call. It also refuses any token that is valid for less than this value, so a ten-minute margin rules out a five-minute token.

Keep the value below the tokens' lifetime. The default, `90s`, fits five-minute tokens, so the developer can remove the override or state it outright:

```yaml
inference:
  credentials:
    supplier: oauth_exchange
    renew_before: 90s
```